**Questions and answers on irregular exports in tres-report-create**

The tres-report-create skill belongs to the TRES Finance plugin for Claude Code and creates TRES Finance reports over GraphQL.

*Which reports need something beyond the standard export parameters?*
The skill names three: `ROLLUP_BREAKDOWN`, `COST_BASIS_INVENTORY` and `ARCHIVED_BALANCES`. With their extra parameters or prerequisites missing, the first comes back empty, the second errors and the third stays pending.

*Where does the asset-class id for `COST_BASIS_INVENTORY` come from?*
The `assetClass` list query returns each class's id, name and symbol:

```graphql
query { assetClass(limit: N) { results { id name symbol } } }
```

*Does the Login History report take a currency or a date range?*
It does not. The `LOGIN_HISTORY` export uses `loginHistoryExport`, whose only arguments are `exportFormat: String!`, `exportName: String!` and `outputFormat: ReportOutputFormat`. Currency, limit and timestamps are absent, and the query returns `{ success reportId }`.

*What fixes `Unknown argument 'X' on field 'Y'`?*
The filter is not available on the chosen query, so the skill says to drop it or switch to a query that exposes it, which is often `transaction`.

*What fixes `Variable '$X' is never used`?*
Either the variable becomes a real argument on the query, or its declaration is removed.

*What fixes `Variable '$X' of type 'A' used in position expecting type 'B'`?*
Claude re-declares `$X` with type `B` and validates the query again.

These three fixes come from the skill's error-to-fix table, which its author describes as covering every failure mode seen against production.